**Which call goes first when a dashboard reattaches to an agent?**

A fleet-maintenance dashboard in Go reattaches to a running Claude Managed Agents session whenever a mechanic reopens a job. The developer's draft fetches everything the agent did earlier and only afterwards starts listening for new activity.

The Go SDK's reconnect pattern uses the opposite order. The event stream is opened first, so it is already open and buffering while the past events are listed:

```go
stream := client.Beta.Sessions.Events.StreamEvents(ctx, session.ID, anthropic.BetaSessionEventStreamParams{})
defer stream.Close()

// The stream buffers while the history is read.
history := client.Beta.Sessions.Events.ListAutoPaging(ctx, session.ID, anthropic.BetaSessionEventListParams{})
```

The `defer stream.Close()` line directly follows the call that opens the stream. The dashboard collects the event IDs from `history`, and only then starts calling `stream.Next()`, skipping any live event whose ID the history already contained.